`ClaudeError.missingCredential` and `ClaudeError.attestationFailed` are the two ways an authentication failure surfaces in Claude for Foundation Models, the beta Swift package that connects Claude to Apple's Foundation Models framework. The first is the general form. The second appears when the app authenticates with App Attest, Apple's service for proving that an installation is a genuine build.